Tomasz teaches secondary-school history and has been told that AI means rebuilding his courses from scratch. Yet the periods and events he covers seem as relevant as ever. The part that no longer works is his take-home essay.

His experience fits a point made in "AI's impact and your discipline", a lesson in Claude Academy's course on teaching AI Fluency: AI disruption is not uniform. The lesson offers two example patterns. A curriculum may stay stable while assessments transform, or pedagogy may evolve while the core content remains constant. Some areas change and others hold steady.

Tomasz's case resembles the first pattern. He can examine curriculum, pedagogy, and assessment one at a time, note that his content has held up, and direct his redesign effort at how he evaluates his students.